A hobbyist named Tomasz is wiring Claude on Google Cloud's Vertex AI into a Python greenhouse logger. Each time Claude asks for his clock function, he prints the response, reads the arguments off the screen and types them into the function call by hand.

Claude's tool use feature already delivers those arguments in a usable form. The tool use block, which is Claude's request to run a function, carries them as a dictionary in its `input` attribute. In this example the block is at index 1 of the response content:

```python
# Access the tool use block
tool_use_block = response.content[1]

# Get the input parameters
input_params = tool_use_block.input

# Call your function with the parameters
result = get_current_datetime(**input_params)
```

The double asterisk (`**`) unpacks the dictionary into the keyword arguments that `get_current_datetime` expects, so Tomasz no longer has to copy values one at a time.